**Reading generated values out of Claude's output**

Only the part of Claude's response from the `<variables>` tag onward is searched for test values in the Claude Cookbook's synthetic test data notebook. The Python code slices the output string `result` at that tag's position, then looks in the slice for an opening and closing tag named after each template variable, with `re.DOTALL` allowing multi-line values. Any variable without a match is skipped. The trimmed text from `var_match.group(1).strip()` lands in a dictionary called `extracted_variables`, keyed by variable name.

```python
extracted_variables = {}
for var in variables:
    var_match = re.search(f"<{var}>(.*?)</{var}>", result[result.index("<variables>") :], re.DOTALL)
    if var_match:
        extracted_variables[var] = var_match.group(1).strip()
```